A group of backend engineers liked having `@Claude` act under each person's own account in their Slack channel. They ask Hiro, the Claude admin, to put that one channel back the way it was, and he goes looking for a rollback.

No rollback exists. The earlier Claude in Slack, labeled **Legacy (disabled)** in the **Claude Tag version** setting, is retired, and neither a workspace nor a channel can be switched to it. The channel stays on **New**, which is Claude Tag: one agent identity for the team, with service credentials at the organization level.

Hiro can address what the engineers miss in other ways. Connections from their linked accounts, GitHub repositories included, don't carry over, so he configures them for Claude Tag. He can also point out that one-to-one direct messages still run on each user's own claude.ai account.